`disableAutoUpdates`, shown in the app as "Block auto-updates", is a boolean managed-configuration key for Claude Desktop on 3P (third-party deployments). It defaults to `false` and has been available since version 1.2581.0. Set to `true`, it stops Claude Desktop from fetching updates at all, and the block has no time limit. Administrators then have to push each new version themselves.